Sixty lines of home-made code in a bakery's wholesale order parser read an identity token, post it to Anthropic and hand the result to the client. The maintainer would like to delete all of them.

The Anthropic SDK can do this job itself through Workload Identity Federation, which swaps an identity provider's JWT for a short-lived Claude API token. With no constructor arguments, the SDK assembles the `POST /v1/oauth/token` request from the environment:

```bash
export ANTHROPIC_FEDERATION_RULE_ID="fdrl_..."
export ANTHROPIC_ORGANIZATION_ID="<organization UUID>"
export ANTHROPIC_IDENTITY_TOKEN_FILE="/var/run/secrets/anthropic.com/token"
```

This path turns on only when all three pieces are present: the rule ID, the organization ID and an identity token. `ANTHROPIC_IDENTITY_TOKEN` can supply the token in place of the file variable. `ANTHROPIC_WORKSPACE_ID` has no bearing on activation, although the exchange requires it when the rule is enabled for all workspaces or for more than one.